Sub-agents is a recipe in the Advanced Techniques category of the Claude Cookbooks (GitHub repository anthropics/claude-cookbooks). It teaches how to use Haiku as a sub-agent in combination with Opus; the README names the two models that way, without version numbers. The notebook is stored at `multimodal/using_sub_agents.ipynb`, in the `multimodal` folder.